Before a law firm sends an invoice to a client, unbilled time and disbursements can be collected, the narratives describing the work can be audited, and candidates for write-off can be flagged. These steps are part of assembling and reviewing a pre-bill in Referent. Within the Referent plugin on the Claude marketplace, the skill that performs them is called `billing-prep`.